Which npm package does a TypeScript project need for Messages API calls to Claude in Amazon Bedrock (`bedrock-mantle`)? It needs the Bedrock-specific one:

```bash
npm install @anthropic-ai/bedrock-sdk
```

The project then awaits a message and searches its content for the first block of type `"text"`, checking that a block was found before reading `text`:

```typescript
import { AnthropicBedrockMantle } from "@anthropic-ai/bedrock-sdk";

const client = new AnthropicBedrockMantle({ awsRegion: "us-east-1" });

const message = await client.messages.create({
  model: "anthropic.claude-opus-5-5",
  max_tokens: 1024,
  messages: [{ role: "user", content: "Write a haiku about rain." }]
});

const first = message.content.find((block) => block.type === "text");
if (first) {
  console.log(first.text);
}
```

The client class, `AnthropicBedrockMantle`, takes its region as `awsRegion`.